**Is overlap between rubric items harmless?** My eval for a Claude explainer bot has "stays concise" and also "avoids unnecessary padding." I figured more criteria means more coverage.

Those two look like one criterion written twice. Part of preparing an eval rubric, the list of criteria a judge grades each output against, is checking that no two criteria score the same underlying thing. When they do, a wordy answer is penalized twice for a single flaw, and length ends up counting double against everything else you're measuring. The second item adds weight without adding coverage. Go through the rubric and ask of each pair whether an output could pass one and fail the other. If it practically can't, merge them into a single criterion.